A volunteer runs a community choir's website as plain HTML files, with no package manager, and wants rehearsals held over Zoom to play on one of its pages. Zoom Meeting SDK Web Component View, which embeds a meeting in a container element, can be loaded from Zoom's CDN with script tags. Five vendor libraries come first from `https://source.zoom.us/{VERSION}/lib/vendor/`, and the embedded meeting script comes last:

```html
<script src="https://source.zoom.us/{VERSION}/lib/vendor/react.min.js"></script>
<script src="https://source.zoom.us/{VERSION}/lib/vendor/react-dom.min.js"></script>
<script src="https://source.zoom.us/{VERSION}/lib/vendor/redux.min.js"></script>
<script src="https://source.zoom.us/{VERSION}/lib/vendor/redux-thunk.min.js"></script>
<script src="https://source.zoom.us/{VERSION}/lib/vendor/lodash.min.js"></script>
<script src="https://source.zoom.us/zoom-meeting-embedded-{VERSION}.min.js"></script>
```

The vendor set is React, React DOM, Redux, Redux Thunk and Lodash. `{VERSION}` is a placeholder for the SDK version, and it appears in all six URLs.